**Would a weekly cron entry be frequent enough for verifying our Access Transparency log, and which `axt-verify` subcommand belongs in it?**

Weekly is too sparse. Schedule it at least once a day; once an hour is reasonable too. The subcommand meant for a scheduler is `run`:

```bash
axt-verify --org 25f6429a-3293-49bf-afed-cb312911554b \
  --state /var/lib/axt-verify/25f6429a-3293-49bf-afed-cb312911554b.state \
  run
```

Replace the UUID with your own organization's, taken from the Claude Console. The `--state` file is where `axt-verify`, Anthropic's verifier for the transparency log (in beta), stores the checkpoint it verified and its progress, so keep the same path between runs. The job also needs `ANTHROPIC_COMPLIANCE_ACCESS_KEY` set in its environment.